An HTTP DELETE on /v1/organizations/claude_tag/slack_channels/{id} removes a ClaudeTag Slack channel resource. Its Go result type is `*anthropic.BetaClaudeTagDeletedSlackChannel`, with `Deleted` placed after `ClaudeTag` in the name, and it is separate from the `*anthropic.BetaClaudeTagSlackChannel` that reads and updates return. The beta method that makes this request in the Anthropic Go SDK is `SlackChannels.Delete` under `client.Beta.Organization.ClaudeTag`.

```go
// body: anthropic.BetaOrganizationClaudeTagSlackChannelDeleteParams
deleted, err := client.Beta.Organization.ClaudeTag.SlackChannels.Delete(ctx, id, body)
```